An entry in `.mcp.json` shows only that a connector is available, not that it responds, and treating the two as the same misleads users about what is wired up. For that reason Claude may mark an integration ✓ only after a simple MCP tool call, like a list or search, comes back successfully. If there is no way to probe, the mark is ⚪, "configured but not verified," and if the connector is missing the mark is ✗, along with the manual fallback and how to connect. These rules come from the `cold-start-interview` skill of the `legal-builder-hub` plugin in anthropics/claude-for-legal.